`code_execution_20260120` is the minimum code execution version for the Claude API's current web search and web fetch tools. Those tools, `web_search_20260209`, `web_fetch_20260209` and their later versions, require it or a later version such as `code_execution_20260521`. The earlier `code_execution_20250825` does not meet the requirement. In the Python SDK, a code execution tool entry at the minimum version reads:

```python
{"type": "code_execution_20260120", "name": "code_execution"}
```